A translator who works entirely online wants to live abroad for a while. She knows what she earns, but she does not know which countries would accept her at that level or what she would have to prepare first.

The Basic Docs plugin for Claude includes a component for this, basicdocs-digital-nomad-visa. It deals with a digital nomad visa for a remote worker and starts from that person's income. According to the marketplace listing, it covers the countries that income reaches, then one chosen country, then that country's documents and forms. Everything is given in the government's own words and in the order to do it. The translator begins with her income, picks from the countries within reach, and works through the sequence. Basic Docs is not legal advice, and it hands nothing in.